**Q: What scenarios does the merger-model skill flex, and at what values?**

Two sensitivity tables come out of Step 5 of the merger-model skill in anthropics/financial-services, Anthropic's GitHub repository. Both report accretion/dilution, the rise or fall in the acquirer's earnings per share from the deal. The first crosses synergies of $0M, $25M, $50M, $75M and $100M with offer premiums of 15%, 20%, 25% and 30%. The second varies the cash/stock consideration mix across 100% cash, 75/25, 50/50, 25/75 and 100% stock, with one row for Year 1 and one for Year 2.